A research agent that runs 30 or more tool calls can build up hundreds of thousands of tokens of history. The Claude Messages API can replace that history with a summary once the conversation hits a configured trigger threshold: a second, separate model call writes the summary, and the agent picks up from it. This mechanism is called server-side compaction. In the Claude Cookbook's Python harness for agentic search it is the `compact_20260112` edit, used with the `compact-2026-01-12` beta.